`skillScanningEnabled` is a boolean key of Claude Desktop on 3P (third-party mode), available since version 3.1623.0. It runs a security scan on each skill or plugin that a user creates or uploads, before the item can be used. Any that fail the scan are blocked, and one judged possibly unsafe becomes usable with a caution. How well the scan catches unsafe skills and plugins depends on the organization's model. Tokens spent on scans count toward the user's usage and token limit.